**Will the MCP Inspector mangle my own `{{name}}` template text?**

*My tool takes a template string with double braces. I've heard the Inspector treats all double braces as variables, so I figured I can't load test it.*

You can. The MCP Inspector substitutes only its own placeholders: `{{seq}}`, `{{worker}}`, `{{uuid}}` and `{{rand:<min>-<max>}}`. Anything else in double braces is sent as written, so an argument that is itself a template, such as `Hello {{name}}`, arrives untouched.

On the command line, substitution happens only in a `--load` run. Within one, placeholders work in any string value of a call's arguments: `--tool-arg`, `--tool-args-json`, a row of a `--load-args-file`, and a scenario step's `args` and `uri`, where a scenario is the weighted mix of calls given by `--load-scenario`.